**`GET /v1/organizations/analytics/usage` and its sort options**

`GET /v1/organizations/analytics/usage` is the usage endpoint of Claude Platform's Usage and Cost Analytics API, which is in beta. It reports an organization's token counts by type. The `order_by` parameter picks how rows are sorted and takes one of five values: `total_tokens`, `output_tokens`, `uncached_input_tokens`, `requests`, or `time`. A request that omits `order_by` is ranked by `total_tokens`. Each call carries the `anthropic-beta: analytics-usage-cost-2026-08-24` header along with an `anthropic-version` header.